**Q: We have a Claude Tag Bundle that everyone in our Slack should be able to use, and another one that's really just for the design team's channel. Do I have to attach the first one channel by channel?**

No. With the beta Claude Tag API, a Bundle attached to a Slack workspace can be used in the workspace and in every channel in it, so one workspace attachment covers the company-wide case. A Bundle attached to a Slack channel can be used in that channel only, which suits the design team's Bundle.

Both attachments go through `POST /v1/organizations/claude_tag/bundles/{bundle_id}/targets`. Send `type: "slack_workspace"` with `slack_workspace_id` for the first Bundle, and `type: "slack_channel"` with `slack_channel_id` for the second.